**From requirement to struct name: picking tool params in the Anthropic Go SDK**

A Go developer usually knows the capability they want before they know its identifier. This guide maps needs to names for Claude API requests.

| You need | Struct |
|---|---|
| Web search | `WebSearchTool20260318Param` |
| Web fetch | `WebFetchTool20260318Param` |
| Memory | `MemoryTool20250818Param` |
| Bash | `ToolBash20250124Param` |
| Text editor | `ToolTextEditor20250728Param` |
| Code execution | `CodeExecutionTool20260120Param` or `CodeExecutionTool20260521Param` |

Every name has a version suffix and ends in `Param`. Once you have chosen, place a pointer to the struct in the matching `Of*` field of a `ToolUnionParam`. A request with four of them looks like this:

```go
resp, err := client.Messages.New(context.Background(), anthropic.MessageNewParams{
    Model:     "claude-opus-5-6",
    MaxTokens: 16000,
    Messages:  messages,
    Tools: []anthropic.ToolUnionParam{
        {OfWebSearchTool20260318: &anthropic.WebSearchTool20260318Param{}},
        {OfBashTool20250124: &anthropic.ToolBash20250124Param{}},
        {OfTextEditor20250728: &anthropic.ToolTextEditor20250728Param{}},
        {OfCodeExecutionTool20260120: &anthropic.CodeExecutionTool20260120Param{}},
    },
})
```

The braces can stay empty because `Name` and `Type` on these structs are `constant.*` types whose zero value marshals correctly. That rule does not cover the tool-search params, `ToolSearchToolRegex20251119Param` and `ToolSearchToolBm25_20251119Param`, whose `Type` you must set yourself.

Web fetch raises one more choice. If a fetch should bypass the cache, give `WebFetchTool20260318Param` the field `UseCache: anthropic.Bool(false)` instead of leaving it empty.